Shortly after hooking his directory up to Claude for Government, Ben, an identity administrator at a housing authority, disables a departed employee and sees a 409 error in the provisioning log.

The cause is an unlinked account. When SCIM, the protocol for pushing directory users and groups, is connected, an existing account must first link to the directory entry with the same email address. Until it does, and while the account is active, Claude for Government refuses the directory's request to deactivate, delete, or change the email address of that user with a 409.

For current staff, Ben has the directory resend the request once the account is linked, which happens at the latest at their next sign-in once they are in an organization. For someone who has left, an Owner deactivates the account, and the directory then resends the request.